When `claude import` keeps reporting that it is not yet available in this build, check whether feature-flag fetching has been switched off in Claude Code. The import flow needs a flag fetched from Anthropic, and it stays unavailable while fetching is off. Any one of these being set has that effect:

```text
CLAUDE_CODE_DISABLE_FEATURE_FLAGS
CLAUDE_CODE_DISABLE_NONESSENTIAL_TRAFFIC
DISABLE_GROWTHBOOK
DISABLE_TELEMETRY
DO_NOT_TRACK
```